Three records in a recruiting-software company's account show no standing in Anthropic's safeguards program, and a developer is tempted to flag all of them at once. They need different handling.

The status is `programs.efs`, the Enterprise Frontier Safeguards (EFS) status on a user profile in Claude Platform. A mark records that a customer is eligible.

- The first record is a customer whom the company found eligible but never marked. Create and mark that customer's user profile.
- The second is a user profile for the company's whole application. Don't mark it.
- The third is a customer who already has a mark, yet `programs.efs` is still `null` (`None` in Python and Rust, `nil` in Ruby, `Optional.empty()` in Java). Ask the Anthropic account team about this one.

A customer who applies to Anthropic directly has no mark, so the marking step doesn't apply to them.